A platform engineer at a logistics company runs Claude Code sessions on the company's own machines. Her team has already set up connectors and allowed domains on claude.ai, and she wants those sessions to use that same access when they call the shipment-tracking service.

The self-hosted Agent Proxy, in public beta, is built for this. It is a proxy that she runs in her own network, between the Claude Code sessions in her self-hosted environment and the services they call. With it in place, sessions on her self-hosted runners can use the Claude Tag bundles on claude.ai that apply to them. A bundle is a named set of access, such as connectors and allowed domains, created in Claude Tag. Her organization needs Claude Tag set up, and a session gets only the bundles that apply to it.